`edits this checkout` is the note that ends a Claude Code `/fork` confirmation in two cases. The first is a session launched inside a worktree of a bare-repository layout: there is no main working tree to return to, so the background copy stays where it is. The second is a session that isn't inside a linked worktree and has worktree isolation turned off, because the copy then edits the files you have open. Copies appear in agent view, which is in research preview.